**Q: Our developers run Claude Code with `ANTHROPIC_BASE_URL` set. Can I count on remote managed settings reaching them?**

Verify it rather than assuming. Remote settings are the highest-ranked managed source, delivered from claude.ai as server-managed settings or by a Claude apps gateway. When a provider or `ANTHROPIC_BASE_URL` is set, Claude Code may skip that source. An administrator should check the fetch outcome on an actual machine to learn whether remote settings apply there.

Under the default `managedSourcesBehavior` value, `"first-wins"`, `/status` also shows which managed source Claude Code used and which it skipped. The sources ranked below remote settings are MDM or OS-level policies (the macOS plist or HKLM registry key), then managed settings files, then the HKCU registry.